**Q: A longtime supplier's latest invoice shows a new remit-to address. I figure the ap-processor skill updates my vendor record to match, right?**

It does not. Under the ap-processor skill in Anthropic's Small Business plugin, remit-to details (where the bill says to send payment) that differ from the vendor record on file are a flag for you, the owner, to verify. The verification is done by phone, using the number already on file. The skill says such a difference is never a reason to update the vendor record from the bill, and it points to the plugin's shared `untrusted-content.md` file for this rule. The differing details are still extracted from the bill as one of its fields.